Keeping approved and unapproved end customers apart needs extra care for a company that offers its customers zero data retention (ZDR) for Claude through a cloud platform. ZDR there may reach everything in an account, project, or subscription, so the way to send approved traffic is a question for the account team. This holds on Microsoft Foundry, on Amazon Bedrock, and on Claude Models on Google Cloud (Google managed). On the last of these, the project serving end customers whom Anthropic hasn't approved must not have ZDR on.